**So our Foundry setup is the Azure-hosted kind, and we've been happy on Claude Opus 4.7. Conversations are getting long, though, and I'd love to summarize them without pausing the chat. Possible?**

The feature you want is background compaction, a Messages API beta (`compact-2026-09-04`) in which the summary request runs while the conversation continues. On Microsoft Foundry (hosted on Azure), however, Claude Opus 4.7 isn't among the supported models. That platform lists just seven: Claude Opus 5.5, Claude Opus 5, Claude Opus 4.8, Claude Sonnet 5.6, Claude Sonnet 5.5, Claude Sonnet 5 and Claude Haiku 5.5.

To use it on Azure hosting, switch to one of those. Microsoft Foundry hosted on Anthropic has a longer list, and Claude Opus 4.7 is on it.